Getting an app onto the Zoom App Marketplace begins with building it and testing it thoroughly. The developer then submits it for review through the Marketplace portal, waits out the review period, and fixes any issues that the feedback identifies. On approval the app goes live, and maintenance follows, which covers monitoring, updates and support. These six publishing steps are set out in the Zoom plugin's Marketplace Publishing & ISV Guide, part of Anthropic's knowledge-work-plugins repository.